Before planning to drop a `{"role": "system"}` message into `messages` late in a conversation on Amazon Bedrock (bedrock-runtime), check which route the application uses to call Claude. Of the two routes, InvokeModel and Converse, just one supports this technique, which is called a mid-conversation system message. The supported one is InvokeModel. A team that wants the feature on bedrock-runtime therefore sends those Messages API requests with InvokeModel and leaves Converse out of the plan.